A Claude plugin submitted with "Publish to org" in a Team or Enterprise organization that requires review displays one of three statuses: pending, changes requested, or published. Changes requested comes with the reviewer's note. During the wait, the submitter is free to keep using and editing their own copy of the plugin, and can withdraw the submission. An email arrives when the plugin is approved.